**Reporting "still working" without a running status**

Three minutes into a video render, your application can see that the job is far from done, and the request for it came from Claude's code. That code stops waiting at about 4 minutes, and the call can't be async. Answer now with a final `tool_result` whose text says rendering continues, and let a later tool call fetch the finished output for Claude. A late result from another async call can share that message. This is the pattern for slow work under programmatic tool calling on the Claude Messages API.